**Which level of TRES settings a change belongs to**

Scope decides where a TRES Finance setting lives. A change limited to one platform like Arbitrum or Ethereum, or optionally to one wallet, such as asset filtering, balance diff, sync date boundaries or commit strategy, falls under Platform Settings. Something that affects the whole org, such as commit scheduling, pricing sources, ERP behavior, which features are on, or how cost basis is calculated, falls under Organization Settings. The TRES Finance plugin's `tres-settings-management` skill for Claude Code works with both levels.